**Q: A Claude account migration failed with `user_not_sole_member_of_source`, and another one with `source_too_large`. What is the "source" here, and what went wrong?**

"Source" is the member's personal Claude account, so both values point to a problem on that side. They appear in the `failure_reasons` array of the Compliance API's `account_migration_failed` activity, returned by `GET /v1/compliance/activities`.

Four values share one meaning, which is that the account is not a single-member personal account that can be migrated:

- `source_equals_target`
- `source_not_personal_org`
- `user_not_member_of_source`
- `user_not_sole_member_of_source`

The value `source_too_large` describes a different problem: the personal account holds more data than a migration can move. One failed activity can list more than one reason, so read the whole array.